Two greetings need replies from Claude Opus 5.6, neither is urgent, and the program is written in Python. It can wrap the Messages parameters of each greeting in `MessageCreateParamsNonStreaming` (from `anthropic.types.message_create_params`), attach a unique `custom_id` using `Request` (from `anthropic.types.messages.batch_create_params`), and submit both together.

```python
import anthropic
from anthropic.types.message_create_params import MessageCreateParamsNonStreaming
from anthropic.types.messages.batch_create_params import Request

client = anthropic.Anthropic()

first = Request(
    custom_id="my-first-request",
    params=MessageCreateParamsNonStreaming(
        model="claude-opus-5-6",
        max_tokens=1024,
        messages=[{"role": "user", "content": "Hello, world"}],
    ),
)
second = Request(
    custom_id="my-second-request",
    params=MessageCreateParamsNonStreaming(
        model="claude-opus-5-6",
        max_tokens=1024,
        messages=[{"role": "user", "content": "Hi again, friend"}],
    ),
)

message_batch = client.messages.batches.create(requests=[first, second])
```

The last line calls the SDK method `client.messages.batches.create`, which uses the Message Batches API.